**Briefing: BWG Global Research in the Claude Marketplace**

BWG Global Research is a plugin listed in the Claude Marketplace on claude.com. Its listing page carries an "Add to Claude" button for adding it to Claude, and its tagline reads "Primary Research & Data. Actionable Intelligence."

*Intended audience.* The plugin is aimed at investors. BWG describes its purpose as giving investors direct access to BWG's proprietary primary research through the AI tools they already use and have customized.

*What a user can do.* BWG names three activities:

1. Search BWG's research Library.
2. Gain access to BWG's upcoming research schedule.
3. Get added to upcoming forums.

BWG attaches a condition to these activities: they are based on subscription entitlements, meaning what a user's BWG subscription grants.

*Tools.* A tool is a named operation that the plugin makes available to Claude. The BWG Global Research plugin provides nine of them:

- `bwg_cancel_event_registration`
- `bwg_forward_schedule`
- `bwg_forward_schedule_changes`
- `bwg_my_registered_events`
- `bwg_register_event`
- `bwg_search_documents`
- `bwg_search_shared_custom_library`
- `fetch`
- `fetch_shared_custom_library`

Seven of the nine names begin with the prefix `bwg_`. The two exceptions are `fetch` and `fetch_shared_custom_library`.